Norges Bank Investment Management, usually shortened to NBIM, is the manager of the world's largest sovereign wealth fund. Anthropic's page for its on-demand webinar about NBIM puts the value of that fund at roughly $1.8 trillion. The figure appears there as the backdrop to NBIM's account of adopting agentic AI, presented alongside technical insights from Anthropic and AWS, under the title "Transforming the world's largest sovereign wealth fund with Agentic AI: NBIM's journey with Anthropic and AWS."